A cloud architect runs a Kubernetes cluster with IPv6 addresses only. Workloads there reach an older inventory service, which speaks only IPv4, through the network's NAT64 translation. He wants Claude Code sessions in the company's self-hosted environment to call that service through a proxy pod that adds the service's credential.

The self-hosted Agent Proxy (public beta) is the product for adding credentials this way, and it can run in a Kubernetes pod of its own, separate from every runner. It has a limit on IPv6-only networks, though: the proxy can't connect to IPv4-only hosts that the network reaches through NAT64.

Because the proxy forwards allowed requests to the host from his network, the inventory service is out of its reach in this layout. Before moving sessions, he should list the IPv4-only hosts that they depend on.